# Questions about the two agent lists in Claude Managed Agents

The `multiagent_20261001` block of a Claude Managed Agents agent (beta; not accepted on Amazon Bedrock, which takes only the `coordinator` type) has two members named `predefined_agents`. They serve different purposes.

**What is the roster?**
It is the list at `subagents.predefined_agents`. The agent hands well-scoped tasks to the agents on it, typically cheaper workers or specialists that carry their own system prompts and tools. An agent with a roster can also have an advisor, a model it consults mid-turn.

**How do I declare one, and how long can it be?**
Write `subagents: {"type": "enabled", "predefined_agents": [...]}`. The roster is optional and takes up to 20 agents.

**Can I watch what a roster agent does?**
Yes. Every roster agent works in a session thread of its own, and you can list those threads and stream them.

**What is the other list for?**
`workflows.predefined_agents` names existing agents that a workflow run may use. A workflow is a program the agent writes to run many agents in phases, and a run is the server's background execution of it. The shape is `workflows: {"type": "enabled", "predefined_agents": [...]}`.

**Do its entries look different from roster entries?**
No. It accepts the same entry forms as `subagents.predefined_agents`, and it also stops at 20 entries.

**If an agent is on the roster, can a workflow run call it?**
Not on that basis. A run draws on the agents in `workflows.predefined_agents` and on agents the workflow defines for itself; the roster plays no part in it.

**Must I have a roster or an advisor before enabling dynamic workflows?**
No. An agent can run dynamic workflows with both, with either, or with neither.